**`allowManagedPermissionRulesOnly` and `allowed-tools` frontmatter**

`allowManagedPermissionRulesOnly`, when set, makes Claude Code v2.1.282 or later ignore the `allowed-tools` frontmatter in skills and `.claude/commands/` files from these places:

- A repository's `.claude/` directory
- `~/.claude/skills/` and `~/.claude/commands/`, including skills synced from claude.ai
- An `--add-dir` directory
- Plugins declared with a `.claude-plugin` manifest inside `~/.claude/skills/` or the project's `.claude/skills/`

Starting with v2.1.284, the field is also ignored in plugins installed from a marketplace or synced from claude.ai, apart from exempt sources.